"Campaign SDK Methods Throw" is a symptom listed in "Common Drift and Breaks", the Contact Center troubleshooting guide of the Zoom plugin for Claude. According to the guide, the errors likely come from one of three sources. The methods may be called before `zoomCampaignSdk:ready`, the SDK's ready event. The API key may be invalid, or the campaign configuration may be missing. The script may be blocked by CSP (Content Security Policy), ad-blockers or the tag-manager path.